**`~~chat` in the productivity plugin**

`~~chat` is the placeholder for the chat category in the productivity plugin of anthropics/knowledge-work-plugins; in plugin files it stands for whichever chat tool the user connects. The plugin includes a server for Slack in this category. Its CONNECTORS.md names two other options, Microsoft Teams and Discord, which are listed as alternatives rather than as included servers.